Tracing an outage back to its root cause and auditing a large codebase are the two examples Anthropic chose to illustrate complex, long-running work. Anthropic says that on jobs like these, one of its models can keep going for hours with little steering. The model it credits with this ability is Claude Opus 5.6, released alongside Claude Sonnet 5.6.